**Undoing a migration in the middle of a conversation**

A team reverts a live Messages API conversation from Claude Opus 5.6 to Claude Opus 5 and plans to return later. While Claude Opus 5 is answering, the reasoning that Claude Opus 5.6 produced is unavailable, as it would be on any other model, refusal fallbacks included. The history should still go out complete on every request. The API removes the thinking blocks that Claude Opus 5 can't read and charges nothing for them. On the switch back, Claude Opus 5.6 reads those blocks once more. This is the outbound rule for model switches.